A palette built on dominant colors with sharp accents does better than a timid one that spreads color evenly, according to design guidance that Anthropic wrote for Claude. The same guidance has Claude settle on one cohesive aesthetic, hold it consistent through CSS variables, and look to IDE themes and cultural aesthetics for ideas. These instructions form the "Color & Theme" item of the `<frontend_aesthetics>` prompt in Anthropic's November 12, 2025 article "Improving frontend design through Skills."